The **Auto-publish** row on a plugin's **Overview** tab, in the developer portal for Anthropic's directory (claude.ai/directory/manage), states which publish setting Anthropic has applied. The settings include:

* **The reviewer publishes only the first version**: the developer selects **Publish** and a reviewer publishes that version.
* **You publish the first version**: the developer selects **Publish** and the version goes live.

With either one, later versions that pass the checks go live by themselves, unless auto-publish is turned off or the plugin is waiting for a reviewer.